How often a Claude plugin runs is reported in up to three places on its page for Team and Enterprise plans. Runs over the last 30 days appear as **Activity**. Your personal runs use a longer window of 90 days and are labeled **You**, a figure displayed when the plugin is opened from your own list of plugins. A per-skill count of runs over the last 30 days is on the **Skills** tab, for pages that have one.